Moving a cache-heavy application between Claude models means rechecking one percentage. Leaving Claude Mythos 5, where it is 10% of base input, for Mythos 5.1 or 5.2 or for Fable 5.1 or 5.2 brings it down to 2.5%. Choosing Opus 5.5 or 5.6, or Sonnet 5.5 or 5.6, makes it 5%. On Claude Opus 5.6, for example, 5% of $4 is $0.20 per million tokens. The percentage in question is the prompt caching read rate.